**Looking up a plugin gives 400 for one ID and 404 for another. Why two errors?**

They signal different problems. The Claude Enterprise Plugins API expects every `plugin_id` to begin with `plugin_`, as in `plugin_01Hq3vX8kZcN2mB7pR4tY9wL`. A value missing that prefix gets `400`, which is what a `marketplace_` or `pluginver_` ID would produce if passed in that position by mistake.

A `404` means the prefix is present but the plugin isn't in your organization's inventory. For a call such as `GET /v1/organizations/plugins/{plugin_id}`, treat `400` as a malformed ID to fix in your code. After a `404`, check the ID against the full list from `GET /v1/organizations/plugins`.